**An allowlist with `sonnet` but no Opus**

Suppose a team runs a Claude Code release older than v2.1.332 on Microsoft Foundry or Google Cloud's Agent Platform, and its enforced allowlist includes the `sonnet` alias without any Opus entry. On those releases and platforms the alias leads to Sonnet 4.5, which has retired there. The team should remove `sonnet` and list the ID of the newer model instead. The setting that holds this allowlist is `availableModels`.